**Worked example: reading a preserved-thinking CI job**

A team runs a Claude API agent on Claude Fable 5.1 and wants CI to catch history edits that invalidate thinking blocks. Preserved thinking requires the `system` prompt, `tools` and messages before each block to stay as sent. The job uses two Python scripts: `prefix_diff.py`, which compares consecutive requests, and `drop_block_probe.py`, which replays captures from a directory holding one conversation per file.

The first version of the probe step is:

```text
python3 drop_block_probe.py captures/
```

The log shows a plan and no traffic. This is by design, because the probe transmits only when given `--yes`. The team rewrites the step as a free counting pass followed by a `drop_block` replay, in which mismatched blocks are removed rather than rejected:

```text
python3 drop_block_probe.py captures/ --yes --count-tokens --mode error
python3 drop_block_probe.py captures/ --yes --json probe.json
```

For the initial paid run they also add `--max-conversations` and `--max-requests` to limit its size. Two other modes remain for local use: `--dry-run` to validate a capture without sending, and `--yes --mode error` to obtain the 400 text.

Next they define how the job interprets exit codes:

| Script | Exit code | Meaning |
|---|---|---|
| `drop_block_probe.py` | 0 | No break |
| `drop_block_probe.py` | 1 | A conversation was inconclusive |
| `drop_block_probe.py` | 2 | At least one conversation broke |
| `prefix_diff.py` | 1 | Any mismatch or chain break |

The probe's codes are not ordered by severity, so the job fails on any non-zero value and does not compare against a threshold. Its report also names the script, since exit 1 means "inconclusive" from the probe and "mismatch found" from the diff.